**Strategy name for pruning thinking blocks?**

*Claude API, long-running agent. Tool results can stay.*

Use `clear_thinking_20251015`. It is one of the two strategy types of context editing, the beta feature that removes stale content from an agent's transcript. Configure it in `context_management.edits`, and send the request through `client.beta.messages.*` with the beta `context-management-2025-06-27`:

```json
{
  "context_management": {
    "edits": [{"type": "clear_thinking_20251015"}]
  }
}
```

The thinking blocks it clears are pruned outright, and no summary takes their place. The other strategy, `clear_tool_uses_20250919`, handles old tool results, so leave it out if those should remain. Summarizing is the job of compaction, a separate feature with the type `compact_20260112` and the beta `compact-2026-01-12`.